Users of a pub-quiz question generator built on Claude Opus 4.5 request a round about the summer of 2025. The developer has seen two dates attached to the model and is unsure which one to trust.

Claude Opus 4.5 lists a reliable knowledge cutoff of May 2025 and a training data cutoff of August 2025. The reliable cutoff is the date through which the model's knowledge is most extensive and dependable, so May is the one to plan around. June through August 2025 falls after it, even though the training data reaches that far. For later topics, Claude Opus 5.6 has a reliable knowledge cutoff of October 2026. It is also the recommended replacement, as Opus 4.5 is deprecated and retires on January 22, 2027.